**Q: I'm a developer who wants to learn Claude's API properly. Does Anthropic have a structured course, and what's in it?**

Yes. Claude Academy, at academy.claude.com, has a course called "Building with the Claude API". It has ten sections, listed in this order:

1. Accessing Claude with the API
2. Prompt evaluation
3. Prompt engineering techniques
4. Tool use with Claude
5. RAG and Agentic Search
6. Features of Claude
7. Model Context Protocol
8. Anthropic apps - Claude Code and computer use
9. Agents and workflows
10. Final assessment

RAG stands for Retrieval Augmented Generation. The course opens with API basics such as getting a key and making a request, and its last teaching section covers agents and workflows.